**Defaults filled in, units converted: where the result may go**

A booking tool adds missing defaults and converts dates before it executes, and the chat layer strips blank lines from replies. Both steps are harmless while their output stays on the application's side. Written back into the transcript, they change turns that the Claude API compares with the `signature` of each later `thinking` block on models with preserved thinking (Claude Mythos 5.1 and Opus 5.5+, for example), and the reasoning after the change is lost or the request fails. What must be echoed is the untrimmed assistant text and the original `tool_use.input`.